**A freelancer's key left in an architecture firm's script**

While prototyping for an architecture firm, a freelancer put a key from his own organization into a script that the firm's agent runs. The script downloads a floor-plan file, lists models and sends a Messages API request. The session belongs to the firm and uses a `limited` cloud sandbox on Claude Managed Agents (beta, header `managed-agents-2026-04-01`).

Because an organization other than the session's owns that key, each step is restricted. File upload and download requests return 404. Other Files API requests return 403, as do Messages API, Message Batches API, Models API and similar requests. The 404 on the floor plan can look like a missing file when the cause is the key's owner.

These errors reach sandboxes in stages from December 14, 2026. The script may run fine for now, but the firm should move these calls out of the sandbox anyway.